How can the author of an open-source gateway for robotics labs be sure that her code never disturbs a conversation's history? Her users point it at many Claude models, and she wants one test suite that fails loudly whichever model they choose.

The Claude API setting for this is `prefix_mismatch_behavior`. On Claude models with preserved thinking, such as Claude Opus 5.6, Claude Sonnet 5.5 and Claude Haiku 5.5, changing the system prompt, tools or an earlier message can invalidate later thinking and fail the prefix check. Setting `prefix_mismatch_behavior` to `"error"` yields the error on every model with preserved thinking, which makes it the value to use when testing a library, proxy or gateway.

A useful case for her suite sends a conversation containing a `role: "system"` message through the gateway, since moving that message into `system` invalidates existing thinking.